Blocked calls on a PC that lacks Git for Windows can come from how a hook's command is written. In third-party (3P) deployments, since Claude Desktop v4.16336.0 of 2026-11-03, the trigger is a command made of nothing but a quoted path or string, with none of `shell`, `args` or `"onFailure": "continue"` present. Installing Git and reopening Claude resolves it. For an `.exe`, remove the quotes and add `"args": []` and `"onFailure": "block"`. The hooks affected are `PreToolUse` and `PermissionRequest`.